Creating a new workspace in a Claude for Government tenant takes a name, a billing account to supply its credits and seats, and optionally an email address for its first Primary Owner. A tenant administrator enters these as **Name**, **Billing account** and **Primary Owner email (optional)** after expanding the **Add organization** section on the Organizations page. There is no wait for the result: the organization is listed right away, and its organization admin view is one click from there.